Priya, a backend developer at a logistics startup, already has a vault set up and wants two things before lunch: to add a new secret for her agent's outbound calls, and then to see everything stored under that vault.

The beta Claude API for vaults handles both jobs on one path. Credentials live under their vault, so the vault's ID goes into the URL, and the HTTP method picks the action:

```
POST /v1/vaults/{vault_id}/credentials
GET  /v1/vaults/{vault_id}/credentials
```

A `POST` to `/v1/vaults/{vault_id}/credentials` creates a credential. A `GET` on that same path lists the vault's credentials. Priya substitutes her own vault's ID for `{vault_id}`, sends the `POST` to add the new entry, and follows with the `GET` to view the list.